An engineer at an education software company has been asked by his manager to submit an improvement to anthropics/k12-teacher-skills, Anthropic's GitHub repository of agent skills for K-12 teachers. He did the work for the company, which may have rights in it, and he wants to know whether the company has to sign anything itself.

The repository's CONTRIBUTING.md addresses this case. When someone contributes on behalf of an employer, and that employer may have rights in the contribution, the employer should sign Anthropic's Corporate CLA (Contributor License Agreement). The arrangement is made by contacting opensource-cla@anthropic.com. Both conditions describe the engineer's situation: he is acting for the company, and the company may have rights in what he wrote. His next step is to get in touch with opensource-cla@anthropic.com to arrange the company's signature.